A biostatistician receives a folder of files from a study team and needs two things: the part with the statistics and a single document to read from start to finish. The folder came from the Clinical Trial Protocol skill, a Claude Code skill in the Claude for Healthcare plugin of anthropics/healthcare, whose last two workflow steps supply both. Step 4, Operations, writes protocol sections 9-12, covering assessments, statistics and regulatory matters, to `04_protocol_operations.md`. Step 5, Concatenate, combines all the sections into the final protocol, `protocol_complete.md`. He reads the statistics in the Operations file and uses the complete file for context. His review matters because the skill's README requires biostatistician review and sample size validation before a clinical study proceeds.